An archivist at a regional theater can't get old Office budget files into Claude, and a half-corrupted Word script bounces too. None of them is tagged restricted. The developer's screener refuses anything whose tag can't be read.

That rule denies `unreadable`, one of the answers in `file.sensitivity_labels.type` that Inference hooks file checks (beta) on Claude Enterprise send to the AI security server. Denying it blocks old Office files with no label. It also blocks encrypted newer Office files and PDFs that need a password or key, if they have no readable label, plus damaged files and files with any other `unreadable` reason.

Flipping the rule has its own cost. With `unreadable` allowed, a file can get past the Microsoft Purview label rule, since a person can cause that answer, for example by encrypting the file. The theater's policy must pick one.